**Custom roles and grants on Claude Enterprise**

A custom role is how an Anthropic-issued program or grant reaches members on Claude Enterprise plans. A grant, also called a program, is what Anthropic issues to an organization once it is approved for a verification program such as the Cyber Verification Program (CVP). The organization adds the grant to a role and assigns that role to groups of members, and the program applies to those members through the role.